Vercel is available for purchase through the Claude Marketplace. An organization that has an existing Anthropic commitment can apply that commitment to buying Vercel there. The marketplace page offers a "Request to buy" option and invites organizations to contact the team to find the right purchasing path.